A team that relied on `speed: "fast"` with `claude-opus-4-8` had to change models to keep that setting working. According to the Claude Platform release notes of October 30, 2026, the model to move to was Claude Opus 5.5. The reason was a deprecation published that day: fast mode, the feature behind that request setting, was being withdrawn from Claude Opus 4.8, with removal planned for November 30, 2026.